**Muting only scheduled run alerts**

Some users want to silence alerts from scheduled tasks, the saved prompts that run on a schedule, while keeping other notifications from Claude Desktop on third-party (3P). Version 20.10192.0 or later allows that. Users who keep the alerts on may see a line from Claude stating its findings when a run has finished, which needs the same version. The control is in **Settings**, under **Notifications**, and is named **Scheduled tasks**.